`backend` and `created_by` are two nested objects in the example response of the beta Update a Memory Store endpoint for Claude Managed Agents on Amazon Bedrock. There, `backend` is `{"type": "managed"}`. The `created_by` object identifies an AWS IAM role through `arn`, `role_id` and a `type` of `"role_actor"`. Both describe a memory store, a named container for agent memories.

```json
{
  "backend": {"type": "managed"},
  "created_by": {
    "arn": "arn:aws:iam::111122223333:role/ExampleRole",
    "role_id": "AROAEXAMPLEID",
    "type": "role_actor"
  }
}
```